`role: "user"` is required on the first entry of the `messages` array sent to the Claude API. A conversation opens with the user's turn, and `assistant` entries can only appear after it. The rule concerns position zero, `messages[0]`, and applies whether the request holds a single question or a long history. The TypeScript example below satisfies it.

```typescript
const messages: Anthropic.MessageParam[] = [
  { role: "user", content: "Give me a word that rhymes with light." }, // first: user
  { role: "assistant", content: "Night." },
  { role: "user", content: "Another one?" },
];
```